**Q: What decides the colours on the morning report's floor view in Claude for Manufacturing?**

An optional `OEE thresholds` line in the plugin's config profile, the plant setup file, sets them. The line can be shared across the company or written as an override for a single site, and it records who confirmed the numbers and when:

```markdown
- **OEE thresholds:** good at or above 75%, poor below 60% - confirmed by <name or role>, <date>
```

When the line is absent, the report uses the defaults of good at or above 75% and poor below 60%, and it says that those thresholds are not confirmed. Onboarding keeps the line as it is when it rewrites the profile.